**`browserExternalPageTools` and `disableBrowserExternalNavigation` beyond the Code tab**

`browserExternalPageTools` and `disableBrowserExternalNavigation` are managed settings keys for the Browser pane in Claude Desktop's Code tab. Setting either one also restricts Desktop's built-in browser in chat and in Cowork sessions of every kind: local, full VM sandbox and remote. Claude Desktop reads the two keys itself, separately from Claude Code, taking them from the admin console or from the machine's Claude Code MDM policy or managed settings file.

```json
{
  "browserExternalPageTools": "disabled",
  "disableBrowserExternalNavigation": true
}
```